When a contract leaves out a standard protection, the default legal position takes its place and usually benefits the counterparty, meaning the other side of the deal. A small or medium business can therefore often face more danger from a contract with no liability cap, no change order process or no consequential damages waiver than from one with an unfavorable clause. This claim comes from the gotchas reference of the contract-review skill in Anthropic's Small Business plugin.